A manager at a coworking space wants to tell members which of them might have a use for Docfarm, a plugin in the Claude marketplace for hosting and tracking documents. Her members do very different work, so she looks at whom Docfarm's listing addresses. It names four audiences. Founders share pitch decks and investor updates while tracking which page gets the most or least attention. Sales teams share presentations and RFP responses with enterprise clients. Consultants co-edit findings with global teams from any AI agent and rebuild old decks into mobile-responsive pages. Agencies and creators distribute media kits, templates, pitches and help docs through a single permanent link. She can pass each group the use that the listing describes for it.